`/effort` sets a new effort level in a Claude Code terminal session, and once the command confirms it, the next message you send runs at that level. A turn already in progress may finish at the old level, which is expected. To switch sooner without interrupting, type something like `keep going` and press `Enter` to queue it. Claude receives the queued message when its current tool calls finish, or at the end of the turn at the latest, and uses the new level from then on.